**What is the CoCounsel Legal listing in the Claude marketplace, and who makes it?**

CoCounsel Legal is a connector from Thomson Reuters. It appears in the Claude marketplace with the line "Thomson Reuters CoCounsel Legal, in Claude," and its purpose is to bring the Thomson Reuters CoCounsel Legal product into Claude. The listing carries an "Add to Claude" button. Adding it is not enough by itself, because the connector works only for people who hold a CoCounsel Legal license, have switched to the next generation of CoCounsel, and have a Thomson Reuters Account. Thomson Reuters content reached through the connector stays subject to the organization's agreement with Thomson Reuters for CoCounsel Legal and to the terms on the listing page.